# How to continue a session on your own machine in a Claude Code project

A project in Claude Code (Projects, public beta) is a long-running conversation where Claude coordinates tasks across threads. A session running on your computer gains the **Continue in project** option once it's connected through Remote Control. Team and Enterprise plans don't show this option.

**Before you start.** The **Require trusted devices** setting must be off for your account. From a project, Claude can't read the transcript of a session that connected while that setting was on.

1. In a session that isn't connected yet, run:

   ```
   /remote-control
   ```

   If the session connected earlier while **Require trusted devices** was on, disconnect it and connect it again before going further.
2. Open claude.ai/code in a browser and find the session's row in the sidebar.
3. Open the row's menu and go to **Move > Continue in project**.
4. Pick a destination:
   - **Continue as new project** creates a project, where Claude reads the session and posts **Setup recommendations** that you confirm. The original session isn't removed from your list, and an unfinished turn carries on. Stop it yourself if you want only the project working.
   - An existing project opens with a message, sent for you, that asks Claude to read the session and resume from where it stopped. The original session stays listed and unchanged.

**When this route doesn't apply.** If the session has no **Move to project** option, and either **Require trusted devices** is on or you don't use Remote Control, transfer the work by hand. In a new or existing project, describe what the session was doing, or push its branch, add the repository to the project, and give Claude the branch name.